Your own certificates for MCP tunnels in Claude Enterprise have the same availability as MCP tunnels themselves. The term covers two options: your own CA, where you create the certificate authority, and your own server certificate, where you also issue the certificate for the tunnel stack's proxy. Both follow the availability of the tunnel feature.